**I assumed anything running through AWS or Google would force base64 for Claude PDFs. Are there offerings without that note?**

Yes, three of them. PDF support is stable on the Claude API, Claude Platform on AWS, and Claude Models on Google Cloud (Anthropic managed), and none of these carries a listed restriction on PDF source type. Source type means how the PDF reaches Claude in a `document` block: by URL, as base64 data, or by Files API `file_id`.

Watch the exact product names, because similar-sounding offerings differ. The base64-only note belongs to Amazon Bedrock, Amazon Bedrock (bedrock-runtime), and Claude Models on Google Cloud (Google managed). Claude Platform on AWS and the Anthropic-managed Google Cloud offering are separate entries from those.